# Reading the status of an External Storage resource

External Storage is a bucket in an organization's own cloud account that receives inference data from Anthropic for each workspace it is attached to. In the Anthropic Terraform provider (public beta), the resource `anthropic_beta_external_storage` reports on that storage through `status`, a read-only attribute. Four blocks are nested inside it: `active`, `available`, `draining` and `pending_configuration`.

Three of the four blocks, `status.active`, `status.available` and `status.draining`, share a pair of read-only fields about bucket checks. The boolean `healthy` tells whether the bucket passed its latest recorded check. The string `last_checked_at` gives the time at which that latest recorded check ran, formatted as RFC 3339. The two fields therefore describe one past event: its outcome and its time.

Because `healthy` reflects a recorded result, it can remain `true` after the bucket has stopped working. The provider's reference page warns against using it for monitoring.

The `draining` block alone has a third field, the read-only boolean `removal_started`. It is true once a delete has begun removing the storage, and that removal can't be undone. From then on the storage can't be attached, and a further delete completes the removal. This state can arise from a delete that appeared to fail: the API refuses to delete storage that is in use, and on `draining` storage a refused delete can still start the removal. In Terraform terms, when `status.draining.removal_started` is true, another destroy finishes the job.